A veterinary clinic chain's status board requests a security summary for each linked organization through the Compliance API's Security posture endpoint. Several clinics always return 404, and the board asks again every cycle. Other integrations are starting to run short of requests.

Security posture has its own lower limit, keyed to the parent organization like the shared limit. A request that the shared limit lets through also counts against the endpoint's limit, so a request refused by the endpoint's limit has still used one shared request.

The 404s count against both limits in three cases: Security posture isn't available to the requested organization, the Security posture page has been turned off for that organization, or the endpoint doesn't serve that organization. Dropping those clinics from the regular cycle saves quota under both limits.